**I've got a PEM bundle with several certificates and the key all in one file. Can I post the whole thing when adding a certificate to a Claude API tunnel?**

No, that bundle breaks two rules. The body parameter of Create Tunnel Certificate (`POST /v1/tunnels/{tunnel_id}/certificates`) is `ca_certificate_pem`, a string holding a PEM-encoded X.509 CA certificate. It must contain exactly one certificate, and it must contain no private-key material. Pull out the single public CA certificate and send only that. Size is capped as well: the maximum is 8KB, expressed as a maxLength of 8192. The endpoint belongs to the Tunnels API, which is in research preview, needs the `anthropic-beta: mcp-tunnels-2026-06-22` header, and may change without a deprecation period.